New output no longer scrolling into view during `ant beta:sessions connect` can mean that the user scrolled up, since doing so pauses following. Pressing End resumes it, and PgUp / PgDn move through the transcript. A developer who also wants to see what a tool received and returned, how many tokens were used, or which status events fired in the Claude Managed Agents session can reveal them with Ctrl+O. Anthropic's `ant` CLI shows them from the start when given `-v` or `--verbose`.